A Slack thread keeps its current model when someone asks Claude for one that falls outside the allowed list. Instead of switching, Claude replies that the requested model isn't available. The list in question is the one Anthropic manages and your organization's settings narrow, and each reply's footer names the model that handled it, so you can see that nothing moved. That is the behavior of model selection in Claude Tag, a Team and Enterprise feature that the Free, Pro, Max, and Ultra plans and third-party deployments lack.